**Q: I left Claude Code in auto mode with prompts set to be denied, assuming it would keep trying no matter how many calls got blocked. It quit with "20 actions were refused". Why?**

There is a limit. In auto mode, where a background classifier checks actions such as shell commands before they run, with `permissions.denyInsteadOfPrompting` on (v2.1.319 or later), Claude Code ends the turn after 20 consecutive calls that the classifier blocked or a safety check refused. You then see:

```text
20 actions were refused and no work went ahead in between, so Claude stopped.
```

The message is a report, so nothing waits for your answer. In a non-interactive `-p` run, Claude Code reports that turn as `error_during_execution`.